An open-source volunteer, Nadia, has a fix for Anthropic's Ruby SDK that slightly alters how existing callers behave. She wants her commit message to land in the changelog properly and wonders whether to mark it as incompatible.

In anthropic-sdk-ruby, Conventional Commits drive release-please, the release automation, and the changelog. The `CLAUDE.md` guide lists the types `feat(scope):`, `fix(scope):`, `chore` and `docs`, and notes that `test` and `ci` are hidden.

The incompatibility marker is not hers to add. A `!` or a `BREAKING CHANGE:` footer cuts a major version, which the guide describes as rare and a maintainer call. Contributors describe the compatibility impact in the PR instead. Nadia starts her commit with the `fix(scope):` form, leaves out the `!` and the footer, and explains in the pull request which callers will see a difference.